The expiry timer on a Claude prompt cache entry begins when the request that writes or reads the entry starts. Completion of the response plays no part in it. Every minute the model spends producing output is subtracted from the entry's TTL (time-to-live), whether that TTL is 5 minutes or 1 hour. On a 5-minute entry, a generation lasting 4 minutes leaves roughly 1 minute in which the following request must begin if it is to find the entry still alive.